Whose GitHub identity an imported Claude Code token authenticates as, and which scopes it was granted, can both appear in the Claude Compliance API feed at `GET /v1/compliance/activities`. Neither is guaranteed. The username is filled in when known, under `github_username`, and the scopes arrive when available as one string, under `granted_scopes`. A token fingerprint cannot be obtained from this record, since `token_fingerprint_sha256` is not populated. All three fields belong to the `github_token_import` activity for personal GitHub access tokens.